Two colleagues at a landscaping firm have different setups. Omar keeps years of estimates in folders on his own computer, while Bea uses a shared machine on which she has never been able to install programs. Both want to hand tasks to Claude through Claude Cowork, the product where Claude works across a user's tools until a job is done. For Omar, the Claude desktop app is the fit: Anthropic calls desktop the place for deep work and the full Cowork experience, where Claude can also use local files and the browser. Bea is served by the web and mobile versions announced on July 7, 2026, in a beta starting with Max users, since users who couldn't install a desktop app can now use Cowork too. The Help Center lists what each surface offers.